Starting a new Salesforce DX project and operating on orgs are separate jobs in the Salesforce Development plugin. For a standard, empty, analytics, agent or React/Angular UI-bundle project, scaffolded and set up end-to-end with an org connected, the skill is `dx-project-create`. For creating, listing, displaying, resuming or deleting scratch orgs, making org snapshots, or opening an org in the browser, the skill that executes the operation is `dx-org-manage`.